Before approving a quarter of work, engineering director Carmen wants to know whether her group needs a large, many-part Claude Code plugin or whether something simpler would do.

The plugin-structure skill, from the plugin-dev plugin in Anthropic's claude-plugins-official repository, addresses this at the end of its advanced example, a made-up `enterprise-devops` plugin that combines commands, agents, skills, hooks, MCP servers, shared libraries and environment configuration. The example recommends this enterprise pattern in six situations: large-scale enterprise deployments, managing multiple environments, complex CI/CD workflows, integrated monitoring requirements, security-critical infrastructure, and team collaboration needs.

Carmen can hold her group's work against that list. If her team deploys across development, staging and production and runs involved pipelines, two of the conditions already apply. For the other end of the range, the same skill includes `minimal-plugin.md`, described as the simplest possible plugin, with a single command and a minimal manifest.